Omar, a demand generation manager, opens Claude at nine on Monday expecting slides that were due at eight. One week the slides are not finished. Another week they are there, but the numbers from one of his tools are missing.

Both symptoms can come from approvals. Omar's readout is a scheduled task, work that Claude runs on a regular schedule, and it uses connectors, which give Claude access to tools such as HubSpot and Amplitude. If a connector tool needs his approval during a run, the run may wait for his answer or finish without that tool.

Scheduled tasks have their own approval mode, so Omar opens the task and checks which mode it is in. A new task may be set to act without asking. He also checks the numbers against the reports before he presents the slides.